**Comparison: Three Jobs That Claude Does on Kodif's Platform**

Anthropic's case study of Kodif, a customer support automation platform built on Claude in Amazon Bedrock, describes three uses of Claude. They differ in what Claude works from and what it produces.

| Use | What Claude works from | What comes out |
|---|---|---|
| Autonomous customer service agents | Natural language instructions from support teams, and multiple tools like Shopify | Handling of complex workflows like refunds and cancellations |
| Agent productivity | Incoming tickets, knowledge base articles, previous tickets, relevant documentation | Generated responses that reflect customer intent |
| Business intelligence | Unstructured ticket content | Trends, buckets of similar issues, emerging problems |

In the first use, the AI agent handles the workflow itself. Each automation includes detailed reasoning for its decisions, which makes the AI's actions transparent and debuggable.

The second use supports the people on the team. Claude analyzes a ticket as it arrives, works out what the customer wants, and draws on knowledge base articles to generate a response. Context from earlier tickets and documentation is incorporated so that responses are comprehensive.

The third use looks across tickets rather than at one. Its audience is support leaders, who use it to understand real-time patterns and to share insights with other departments.

Kodif also emphasizes explainable interfaces, meaning interfaces that let human operators understand and monitor AI decisions. Detailed reasoning is shown for every AI action, so support teams can debug issues and improve their knowledge base in real time.